**A rotation logged for a credential that was brand new**

Backend developer Felix stored a sign-in credential for his team's MCP (Model Context Protocol) directory listing for the first time, yet the log says it was rotated. He wonders whether someone else had added one earlier.

Not necessarily. In Anthropic's Compliance API activity feed (`GET /v1/compliance/activities`), the `action` on an `mcp_directory_server_updated` activity normally reads as follows: `credential_set` when a sign-in credential was stored for the listing, `credential_rotated` when a stored credential was replaced, and `credential_cleared` when one was removed.

These labels loosen when it isn't known what was stored beforehand. Then `credential_set` may refer to a client ID that already existed, `credential_rotated` may describe a credential saved for the first time, and `credential_cleared` may describe removing something that was never there. Felix's entry fits the second exception, so it doesn't prove an earlier credential existed.